The operations screen at a trucking company lights a dot as each helper starts and finishes analyzing route logs, but clicking a dot shows no text. The developer subscribed to only one feed.

That feed is the primary stream of a Claude Managed Agents (beta) session. During a workflow run, an execution of an agent-written program with one session thread per agent, four thread events also arrive there: `session.thread_created`, `session.thread_status_running`, `session.thread_status_idle`, and `session.thread_status_terminated`. They are enough for the dots. A thread's message events stay on its own stream, so the click handler should read or stream that thread, identified by `session_thread_id`.

For the company's backend, the server sends a run thread's thread webhooks as for any child thread. The `workflow_run.*` events themselves don't trigger webhooks.